**Choosing which tab's console to read**

The active tab is the default target when the Claude beta Messages API's `read_console` browser tool is called without naming a tab. To read console output from a specific tab, the call supplies that tab's identifier in `tab_id`, an optional value that is either a string or null. `tab_id` is the only field of the tool's input object, `BetaBrowserReadConsoleInput`, where it is declared like this:

```
tab_id: optional string or null
```